The Agent Skills feature, which packages instructions and resources for Claude, has three key benefits. Specialization tailors Claude's capabilities to domain-specific tasks. Reduced repetition comes from creating a Skill once and having Claude use it automatically afterward. Composition means that several Skills can be combined to handle a complex, multistep task, such as one that analyzes a spreadsheet and then builds a slide deck from the results.